For the session tool runner in Claude Managed Agents (beta) to execute a custom tool, the TypeScript code must state what the tool is called, what it does, what input it accepts and how it produces a result. These become `name`, `description`, `inputSchema` and an async `run` function. The schema is written in Zod, for example `z.object({ test_path: z.string() })`, with `z` imported from `zod/v4`. All four fields are passed to a helper from `@anthropic-ai/sdk/helpers/beta/zod` called `betaZodTool`.